**Design note: how Claude Code 2.1.359 handled interruptions**

Work in Claude Code can stop partway for several reasons: the network drops, the program crashes, a response is flagged, or a usage limit is reached. The release of January 5, 2027, version 2.1.359, changed the recovery for each of these. The changes answer three questions.

*How soon does work restart?* After a short network outage, Claude Code began retrying within seconds of the network returning. The earlier delay could reach 40 seconds. This faster recovery carries a condition: it holds when no hooks are set up.

*What should not be repeated?* Two changes gave Claude more to go on before acting a second time. On resuming after a crash, Claude checks whether a background command was the cause before running that command again. When a response is flagged and a fallback model takes over, the fallback model is told which tool calls had already started. The stated effect is that it is less likely to repeat them, which is a reduction in risk and not a guarantee.

*Can the user see why nothing is happening?* The agent panel began reporting on stalled background agents. An agent that is waiting for a usage limit says so, and so does one that has been retrying for a minute. In both cases the panel also says when the agent will try again, so a wait with a known cause and a retry time can be read directly from the panel.